An immigration clinic student inherits three files at the semester handover: a recent arrival seeking protection, a client who just received a final order, and a client with a response due in immigration court. He hopes a standard number exists for each.

The federal plausibility bands in Anthropic's legal-clinic plugin (Claude for Law School Clinics) give rough windows for two of them. The asylum one-year filing rule is put at about 1 year from most recent entry (8 USC § 1158(a)(2)(B)), and exceptions exist. A motion for reconsideration before EOIR is put at about 30 days after the final order (8 CFR § 1003.23(b)(1)), to be confirmed.

The third has no number. A typical EOIR or immigration court response or motion runs per the NTA or order, with no universal default. The note says: "Read the order; do not assume."